Week 1 is a checklist section in the plan that the `/onboarding` skill generates for a new hire. The skill is part of Anthropic's HR plugin (`human-resources`) in the GitHub repository anthropics/knowledge-work-plugins, and its template lists six items for the first week:

```markdown
### Week 1
- [ ] Complete required compliance training
- [ ] Read key documentation: [list for role]
- [ ] 1:1 with each team member
- [ ] Shadow key meetings
- [ ] First small task or project assigned
- [ ] End-of-week check-in with manager
```

The `[list for role]` placeholder stands for the documentation that fits the new hire's position.